Searching the SDK for a special "load skills" call, a Python developer at a secondhand bookshop marketplace comes up empty. Her pricing procedures are in GitHub under `.claude/skills`, and she already has an `agent` and a cloud `environment`.

Claude Managed Agents (beta) needs no separate request. Skills are `SKILL.md` instruction folders, and an ordinary GitHub mount at session creation loads them:

```python
session = client.beta.sessions.create(
    agent=agent.id,
    environment_id=environment.id,
    resources=[
        {
            "type": "github_repository",
            "url": "https://github.com/org/repo",
            "mount_path": "/workspace/repo",
            "authorization_token": "ghp_your_github_token",
        },
    ],
)
```

Here `client` is `anthropic.Anthropic()`. When the session starts, the repository's root `.claude/skills` directory is scanned and each skill in it becomes available to the agent. This works in cloud sandboxes. The platform doesn't review those skills first, so the `url` must point to a repository she trusts.